Priya runs logistics for a small brewery and is writing a Rust chatbot that checks stock through an MCP server. Her first version sends one request to Claude and prints whatever comes back. Questions that need two lookups end halfway, and she can't tell when an answer is finished.

The Rust client in the Model Context Protocol "Build an MCP client" tutorial (docs version 2026-07-28) handles this in `process_query`. The method sends the query to Claude along with the server's tools and then loops. Every pass saves the reply's `text` blocks and gathers its `tool_use` blocks, which are Claude's requests to run a tool. A reply containing no tool use ends the loop, and the collected text becomes the answer:

```rust
if tool_uses.is_empty() {
    return Ok(final_text.join("\n"));
}
```

Otherwise the tools run and another request goes out, up to `MAX_TOOL_TURNS` rounds.